**Q: I'm fairly new to this and always end up picking an API that turns out not to do what I need. If I search with the Orbit by Postman plugin, what do I actually get back?**

You get API endpoints along with information about their capabilities and limits. The discover component of Orbit by Postman API and MCP Server, a plugin in the Claude marketplace, runs the search through Postman Orbit. According to the listing, it returns endpoints with `evaluateGuide` fields, which show what each API can and can't do. After you choose among the results, discover can also generate an integration task brief for the ones you picked.